**No copy option on screen while closing a personal Claude account**

A Team or Enterprise member who goes to Settings > Account > Close your personal account, chooses "Start fresh," and reaches the next step may find no way to request a copy of their chats, projects, and memory. The absence has a plain meaning: that account can't get a download. Take this into account before clicking "Delete account," since the closure is irreversible and the data gets deleted under Anthropic's data retention practices. The missing choice is labeled "Download your data" on accounts that have it.